To limit what an AI agent can do regardless of the instructions it receives, Anthropic recommends combining sandboxes, egress allowlists and single-purpose agent identities. A sandbox isolates the agent, an egress allowlist restricts its outbound connections to approved destinations, and a single-purpose identity is tied to one job. Anthropic calls this containing the blast radius, and made it a topic of "How Anthropic secures its agents," a webinar scheduled for January 20, 2027.